**Does my Inference hooks server see every tool call, even ones made from inside code execution?**

*I assumed calls made by Claude's generated code are invisible to us, but that everything else always shows up.*

Both assumptions need correcting. Inference hooks, a Claude Enterprise feature, send your AI security server tool call frames: requests that list tool calls and wait for an allow or deny verdict. When Claude runs code in the code execution tool, that code can itself call tools, and Anthropic delivers those calls in separate tool call frames before they run.

Coverage isn't total, though. Certain tool calls might be left out, and if a response contains only calls of that kind, no tool call frame is sent for it. A missing frame therefore doesn't show that Claude called no tools.